The `max_tokens` value on a Claude API request is shared by thinking (Claude's reasoning) and the text of the reply, and it cannot be exceeded. Set it too low and the answer is cut off. Its scope is one request, so each request in a tool loop has a separate limit. Pacing the full agent loop is the job of a task budget, which tells Claude how many tokens the loop has and acts as a target, not a cap.